**Q: I got a notification that a contractor invited someone to my Claude artifact. I thought only I, as owner, could do that?**

The owner can always send email invitations where the beta feature is available, but on Team and Enterprise plans the owner isn't the only one. Anyone who can edit the artifact can also invite people, and that includes people who were themselves invited from outside your organization. If your contractor has Editor access, they were able to invite someone. The notification you received is expected: Claude notifies an artifact's owner when someone else invites a person or changes an invited person's access.